**What fields go in `auth` for a grant credential?**

For a workload authorization grant (beta) in self-hosted Claude Managed Agents, where the server gets an OAuth token on an agent's behalf, the vault credential's `auth` object looks like this:

```json
{
  "type": "wag",
  "mcp_server_url": "https://mcp.example.com/tickets",
  "scope": "tickets:read"
}
```

`type` is `wag`, and `mcp_server_url` points at the MCP server. `scope` is a single string that holds a space-separated list. You can omit `scope`, in which case the authorization server's rules set what the agent can access. Keycloak is the exception: when it's your authorization server, always set a scope on the credential.